**"Unknown named parameter" after upgrading the Claude PHP SDK**

Seeing "Unknown named parameter" from a `with()` call on a beta Managed Agents class points to a leftover `type:` argument. In the SDK release for API version `2026-10-21`, required single-value `type` properties became strings that already default to their only value, so the parameter was taken out of `with()`. Positional calls need review as well, because everything passed after the old `type` slot shifts one place earlier. The corrected call for a text block is:

```php
ManagedAgentsTextBlock::with(text: 'Hello Claude!');
```